**`mcp__<server>__<tool>` tool names**

`mcp__<server>__<tool>` is the name under which Cowork and Claude Code call each connector (MCP server) tool. In Compliance API transcripts of their local sessions, available to Claude Enterprise organizations, it is the `name` of the `tool_use` block for the call. Claude Science transcripts differ: no block there is named after a connector, because Claude Science calls connectors from code that it runs through its `repl` tool.